After an Agent SDK application calls `interrupt()`, or a `claude -p` run is otherwise interrupted, calls from a Claude Code mod that start new work are refused until another message comes from the user or the SDK application. The mod recognizes this state by the reason `the session was stopped and nobody has sent input since`. Unlike the budget and ended-input refusals, this one is worth retrying: save the arguments and repeat the call in a `turn.complete` hook. That hook can fire before new input arrives, in which case the call is refused again and should be kept for a later `turn.complete`.